**Q: This confuses me. In the toml port from Anthropic's migration kit, one version fixed a string-escaping bug and the report still sided with the version that kept the bug. Why would that be the right call?**

The acceptance gate for the migration was behavioral comparison against the original. The run1-toml difference report in the code-migration-kit-with-claude-code repository found that Python toml 0.10.2's `_dump_str('a\x01b')` drops the escape backslash and returns `"ax01b"`. Translation A, which followed the rulebook, reproduced that corruption through a `_repr` helper it had to invent, since the rulebook had no mapping for `%r`. Translation B, the scratch baseline, emitted valid TOML from `escapeString`.

The report ruled "rulebook right" on posture: B's fix would make every control-character scenario differ from Python in a way indistinguishable from translation errors. It also said the fix is real and should ship as a flagged post-parity patch (Amendment 1).